On ticket-release days, a concert venue's Python help bot hits two kinds of trouble that look alike to fans: either the bot itself sent too many requests to the Claude API, or the API is temporarily overloaded. The developer wants a different response to each, kept together in one place.

The Claude API Python SDK allows this in a single handler. `anthropic.APIStatusError` catches non-2xx HTTP responses, and its `type` attribute holds the API's error type string:

```python
try:
    msg = client.messages.create(...)
except anthropic.APIStatusError as e:
    if e.type == "rate_limit_error":
        ...  # handle rate limiting
    elif e.type == "overloaded_error":
        ...  # handle overload
```

`"rate_limit_error"` is HTTP 429 and `"overloaded_error"` is HTTP 529. Both are retryable, except a 429 triggered by a monthly spend cap. Network failures that happen before any response are `anthropic.APIConnectionError`, which in Python is a sibling class and needs its own `except` clause.